To have Claude read just one relevant file and leave the rest unopened during a conversation, a skill author can split a skill that spans several distinct processes or options. Each process or option gets its own file, while SKILL.md, the skill's main file, lists what is on offer and points to those files through relative paths. Anthropic recommends this layout in its November 19, 2025 guide "How to create Skills," where it is called the "menu" approach.